A script that downloads a file may work in one Claude product and fail in another. Network access depends on user or admin settings on claude.ai, is absent on the Claude API, and is full in Claude Code. Package rules differ too: the Claude API allows no installation during execution, while Claude Code favors local installs over global ones. These differences are the runtime environment constraints of Agent Skills, the modular bundles of instructions and resources that extend Claude, and each Skill has to be designed with its target surface in mind.